**Q: To force a logout in Claude Enterprise, my plan is to delete the user via the Admin API and then re-invite them. Is there anything less drastic?**

Yes, and deletion is the wrong tool for that job. `POST /v1/organizations/users/{user_id}/sign_out` signs the member out everywhere while leaving them in the Claude Enterprise (claude.ai) organization. This endpoint is in beta.

`DELETE /v1/organizations/users/{user_id}` does something different: it removes the member from the organization, so keep it for people who should no longer belong. Be aware that members holding the administrative roles `owner`, `membership_admin` or `primary_owner` cannot be modified or removed through this API.

Since one call is a member `POST` and the other a member `DELETE`, both need an Enterprise Admin API key with the `write:members` scope.